**Will my upload be held until its scan finishes?**

*I assume Claude Enterprise keeps serving the previous plugin version in the meantime, like a normal blue-green deploy.*

That assumption causes downtime on an unpinned plugin. A version uploaded through the Plugins API never waits for its content scan; the scan runs in the background, and you read the version to see the result. With scanning on, once the upload becomes the served version, members lose the plugin until its `content_scan` reads `completed` with `pass` or `warn`. No earlier version is served as a fallback.

To keep members on the current version during the scan, pin the plugin before uploading by choosing that version with `POST /v1/organizations/plugins/{plugin_id}`. Decide deliberately, because a pin cannot be undone.